Once per message the user sends, and no more than 20 times per chat in 24 hours: that is the cap on how often Claude Science's automatic check of code-based analyses, called auto-review, will run. Its reach is bounded as well. Outside sources go unchecked, files on the user's own computer or connected machine can't always be opened, a very long analysis may be reviewed only in part, and some problems can be missed.